# Review: an allowlist made only of objects

A pull request for a Claude Desktop on third-party (3P) deployment, version 20.3155.0 or later, sets `allowedEgressHosts`, the list of hosts the agent may reach, to this:

```json
[
  { "host": "*", "tools": ["WebFetch"] },
  { "host": "$packageManagers", "surfaces": ["claude", "code"] }
]
```

**Comment 1: the browser is left open.** The built-in browser, previewed pages and MCP Apps read only entries that aren't objects. With nothing but objects here, they behave as though the list were unset, so Claude can open any site in the built-in browser and previewed pages load without limit.

**Comment 2: the result depends on how the device is configured.** Where a local configuration file is the device's only configuration, this list also leaves MCP Apps in Code sessions unrestricted, and it doesn't turn on the sandbox in Code sessions. On other devices, MCP Apps in Code sessions load from no website. To keep all of these closed, add an entry that matches no website and leave `builtinBrowserAllowedDomains` empty:

```json
[
  { "host": "*", "tools": ["WebFetch"] },
  { "host": "$packageManagers", "surfaces": ["claude", "code"] },
  "none.invalid"
]
```

**Comment 3: terminal users.** Claude Code in the terminal, where it follows the Enterprise Admin Console settings, receives no object entries. An all-object list doesn't switch its sandbox on, so shell commands there can reach every host. Name hosts explicitly if those commands need limits.

**Comment 4: GitHub is an outbound path.** `$packageManagers` contains `github.com`, and a shell command can send data to it signed in as any account. Please confirm the complete set of hosts by adding the entry in the in-app configuration window and looking at the **Egress** section.